The string `"github"` appears twice when a Java developer sets up the server at `https://api.githubcopilot.com/mcp/` for an agent in Claude Managed Agents (beta). It is used once as the server's name and once to say which server a toolset comes from. On `AgentCreateParams.builder()`, the first use is `.addMcpServer(BetaManagedAgentsUrlMcpServerParams.builder().name("github").url("https://api.githubcopilot.com/mcp/").build())`. The second is `.addTool(BetaManagedAgentsMcpToolsetParams.builder().mcpServerName("github").build())`. Together they produce an MCP-enabled agent in the Anthropic Java SDK. Credentials stay out of both and are supplied through the session's vault.